**We send our gateway SSO settings from a bootstrap server, and users have to approve them before they take effect. I assumed admin config just applies. What's going on?**

`inferenceGatewayOidc` in Claude Desktop on 3P (third-party deployments) is a consent-required key, so the delivery route decides whether the user is asked. When a bootstrap server delivers the value, it applies only after the user approves it. The exception is when machine-scoped device management set that server's address. The `trustBootstrapDelivery` key overrides this default behavior.

No approval is needed if you set the value in an MDM (mobile device management) profile, in the local configuration file or in the Enterprise Admin Console. The same consent rule covers `inferenceIdpOidc`, the key that replaces the deprecated `inferenceGatewayOidc`.